**Sending a failed continuation again is not free**

Suppose a request that continues a paused Claude turn fails, and the application retries it. If the Claude API serves the retry, it bills for it, exactly as it bills every other request it serves in that turn. The retry may also cause server tools to run a second time. For these turns, which use the Resumable Messages beta, the safeguard on spending is a budget set for the turn as a whole.